Anthropic's AI-native SDLC playbook keeps the decision to build in human hands. A human teammate always decides whether the spec (`spec.md`, the requirements and design document) and the intent (`intent.md`, the proto-spec of the idea) progress to build. The product owner makes that call and consults a technical lead for anything the organization classes as higher risk. Accepting the spec is what starts the plan mode play in Stage 3: Build.